**Q: We send Claude Code metrics and logs to our OpenTelemetry collector, configured in the Enterprise Admin Console. Can we treat that as a complete, tamper-proof record of who did what?**

No. A developer can still stop the OpenTelemetry export on their own computer, for example by setting a very short export timeout. They can also change the identity that the export sends, so the identity in a record isn't proof of who ran the session. Neither action requires administrator access. Some sessions, such as `claude ssh` sessions, send nothing to your collector at all. If your goal is to log each model request from Claude Code in the terminal, use an LLM gateway, which is also the way to enforce budgets and rate limits.